**I've been copying Zoom SDK names out of the Claude Zoom plugin's skill docs. I assume I should still double-check them before we ship?**

Yes, check them. The Meeting SDK Web Component View runbook in the Zoom plugin (found in Anthropic's `knowledge-work-plugins` repository) warns that SDK and API names can drift by version, and it says to validate current names against the docs or raw docs before release. It lists where to look. The official docs are at https://developers.zoom.us/docs/meeting-sdk/web/ and https://marketplacefront.zoom.us/sdk/meeting/web/components/index.html. The raw docs in the repo are listed as `raw-docs/developers.zoom.us/docs/meeting-sdk/web/component-view/` and `raw-docs/marketplacefront.zoom.us/sdk/meeting-sdk/web/component-view/`.